A museum commissions a book-length exhibition catalogue from Claude. The developer's script continues the response once, but the second response also stops short, and the catalogue still lacks its final chapters.

Resumable Messages (beta on the Claude API, header `resumption-2026-10-08`) allows a turn to take several resuming requests, so manual resuming is a loop. It repeats while `stop_details.resumption` has the type `available`. On each pass, the script first adds the response's `content`, its complete blocks, to the one `assistant` message at the end of `messages`. Next it sets `resumption.token` to the resumption token of that latest response. Then it sends the request again, changing only the fields that are allowed to change.

The loop stops when `stop_details` has no `available` token. Since the API bills each request that it serves, the script should also stop at its own limit for the turn.